`webinar.created`, `webinar.updated`, `webinar.deleted`, `webinar.started` and `webinar.ended` are the five webinar events that the Zoom plugin's webhooks reference lists. The Zoom plugin is a partner-built Claude plugin in the GitHub repository anthropics/knowledge-work-plugins. Each name is a Zoom webhook event reporting that a webinar was created, updated, deleted, started or ended.